Version 0.10.2 of toml, an MIT-licensed PyPI package by uiri and contributors, was the migration target when the Claude Code Migration Kit had its first dogfood run. That library was analyzed and was never vendored, which means no copy of it was bundled into the kit. The artifacts from this migration carry the name run1-toml and sit in `examples/run1-toml` of the GitHub repository anthropics/code-migration-kit-with-claude-code.